**Decision guide: Claude Code or Computer Use?**

Claude Code and Computer Use are both built by Anthropic, and they suit different kinds of work. The choice turns on what the task is and where it takes place.

**Choose Claude Code for programming tasks in the command line.** Claude Code is a terminal-based, agentic coding assistant. It fits requests such as these:

- A bug needs fixing, and files must be edited to fix it.
- A developer has a coding question and wants an answer at the terminal.
- A development workflow needs assistance.

**Choose Computer Use when the task happens on a desktop.** Computer Use is a set of tools through which Claude interacts with a full desktop computer. It fits needs such as these:

- Claude has to visit websites or browse the internet.
- The work is done inside a desktop application.
- Completing the task means navigating a visual interface.

**Sample cases**

*"I want Claude beside me in my shell while I debug."* This describes Claude Code, which makes Claude available right in the command line and can edit files to repair bugs.

*"The job can only be done through an application's visual interface."* This calls for Computer Use. Tasks that require visual interface navigation are among its capabilities, and this is where it dramatically widens what Claude can do compared with text-only interaction.

*"I need Claude to open a website and then work in a desktop program."* Computer Use covers both halves, since it supports web access as well as interaction with desktop applications.